**`events.md` in the Zoom plugin**

The file `skills/rest-api/references/events.md` belongs to the partner-built Zoom plugin in Anthropic's `knowledge-work-plugins` GitHub repository. Titled "Zoom Events API", it describes itself as the authoritative endpoint inventory for Events. It mirrors the official Zoom API Hub OpenAPI document for that product area, which is published at this address:

```
https://developers.zoom.us/api-hub/events/methods/endpoints.json
```

The HTTP methods and paths in the file are generated from the `paths` object of that OpenAPI document.